**Switching back after a fallback, and the thinking Claude can read**

Switching back means sending a Claude Platform conversation to the originally requested model again after a fallback model answered a request that the first model refused. On that return, the requested model reads its own thinking blocks and also the ones the fallback model wrote. One exception applies: certain pairs of models work only on particular cloud platforms, and Claude's Preserved thinking documentation names those platforms. Before relying on both sets of reasoning for a pair such as Claude Opus 5.5 and its fallback `claude-opus-5`, check whether the pair is one of these.